Lead selection in the Model Context Protocol (MCP) Governance Working Group is made by consensus of the working group, following MCP's standard decision-making process: lazy consensus first, with a formal vote as the fallback. The group's choice is not final at that point. Core Maintainers ratify it as an amendment to the charter, since the table naming the group's leadership is itself a part of that charter.